**Proxy URL parsing at Claude Code launch**

A proxy URL that Claude Code can't parse is caught early. If the value comes from your shell or from `~/.claude/settings.json`, Claude Code stops launch and prints an error that names the variable you need to fix. Most other network mistakes don't get this treatment. A proxy address that points to the wrong place, or a certificate path that is bad, usually goes unnoticed at startup and surfaces as a connection or certificate error when a later request is sent.